A product's own editor or dashboard, embedded as a website in an MCP App view, may need more space than it gets within a Claude conversation. The browser's `Element.requestFullscreen()` isn't a dependable answer, since it should be expected to fail in both the view and the embedded site. To enlarge the area available to the site, the developer shows the MCP App in Claude's side panel or full screen.